**`list_time_records` and its `source` field**

`list_time_records` is the Gusto tool that the payroll-prep skill, in Anthropic's small-business plugin, uses to get hours for a pay period. Its `source` field is read before anything else. The value `native` returns shifts with clock-in, clock-out and breaks. The value `third_party` returns timesheets from the company's time-tracking partner; `get_time_sheet` gives the per-day line items for any one of those, though it refuses native shift ids. The value `none` means Gusto holds no hours for the company, so a spreadsheet supplies them.